# Troubleshooting: A Forecast Overstates Claude Sonnet 5 Spending

**What you see.** A spending forecast for a Claude API application on Claude Sonnet 5 jumps by half from September 2026 onward.

**Likely cause.** The forecast encodes a price change that was cancelled. At launch, Claude Sonnet 5's $2 input and $10 output per million tokens (MTok) were announced as introductory pricing through August 31, 2026, with a rise to $3/$15 scheduled for September 1, 2026. That increase will not occur, and $2/$10 is now the standard price.

**Second possible cause.** The Sonnet 5 row was copied from an older model. The $3/$15 pair does belong to Claude Sonnet 4.6, which also charges $3.75 / MTok to write to the 5-minute prompt cache, $6 / MTok to write to the 1-hour cache and $0.30 / MTok for cache hits and refreshes (reads of a cached prefix). Claude Sonnet 4.5 and Claude Sonnet 4 are listed at those same rates, though Sonnet 4.5 is retired except on Amazon Bedrock (bedrock-runtime) and Sonnet 4 is retired except on Claude Models on Google Cloud (Google managed).

**Fix.** Enter these values for Claude Sonnet 5, all in USD per MTok: $2 base input, $2.50 for 5-minute cache writes, $4 for 1-hour cache writes, $0.20 for cache hits and refreshes, and $10 output.

**Related check.** Claude Sonnet 5.6 and Claude Sonnet 5.5 match Sonnet 5 on four of those five rates. Their cache reads cost $0.10 / MTok, because they are priced at 0.05x base input, whereas Sonnet 5 uses the standard 0.1x. Reusing the Sonnet 5 row for either newer model doubles the projected cache-read cost.